**Layout of the multi-line Claude Code status line example**

The multi-line example script produces two rows in the status line, the script-driven bar at the bottom of Claude Code. Row one has the model name in cyan, the directory name and the git branch. Row two has a color-coded progress bar for context window usage, the usage percentage, the estimated session cost in yellow and the duration. The final lines of the Bash version print them:

```bash
echo -e "${CYAN}[$MODEL]${RESET} 📁 ${DIR##*/}$BRANCH"
COST_FMT=$(printf '$%.2f' "$COST")
echo -e "${BAR_COLOR}${BAR}${RESET} ${PCT}% | ${YELLOW}${COST_FMT}${RESET} | ⏱️ ${MINS}m ${SECS}s"
```